**Q: Full tool list for the Monk plugin?**

The Claude marketplace listing for the Monk MCP server, which connects AI assistants to the Monk Finance Platform, names ten tools. In the order listed, they are:

1. `get_customer`
2. `get_invoice`
3. `get_invoice_conversation`
4. `list_ar_conversations`
5. `list_customer_balances`
6. `list_customers`
7. `list_invoices`
8. `list_organizations`
9. `get_customer_by_stripe_id`
10. `get_customer_activity`

Five of the names begin with `get_` and five begin with `list_`. The listing describes the server's tools as being for querying and interacting with your data, with permissions enforced by security roles.